**Q: We're moving our Claude Code self-hosted runners from a trial to production. Restarting them by hand won't scale. What's the recommended setup?**

Run them under an orchestrator with two behaviors. First, it should restart a runner whenever the runner exits, because these processes, which execute cloud sessions on your infrastructure, can exit on their own: by design when no session is left running, and sometimes after losing contact with Anthropic. Second, it should lengthen the wait between restarts when a runner repeatedly exits right after starting. Claude Code's "Deploy to production" guide covers running the fleet under Kubernetes or Compose, along with hardening, egress control and git credentials. Keep in mind that self-hosted environments are in public beta on the Team and Enterprise plans.